**Calling Create Tunnel with curl**

Create Tunnel (`POST /v1/tunnels`) in the Claude API can be called from a shell with curl. The command below creates an MCP (Model Context Protocol) tunnel named "Internal MCP servers" and, on success, returns the tunnel object with status 200. The Tunnels API is in research preview, requires the beta header shown, and may change without a deprecation period.

```bash
curl https://api.anthropic.com/v1/tunnels \
    -H 'Content-Type: application/json' \
    -H 'anthropic-version: 2026-10-21' \
    -H 'anthropic-beta: mcp-tunnels-2026-06-22' \
    -H "Authorization: Bearer $ANTHROPIC_API_KEY" \
    -d '{
          "display_name": "Internal MCP servers"
        }'
```